**`/code-review` started by Claude on more setups**

`/code-review` in Claude Code was changed in version 2.1.246 (August 25, 2026) so that Claude could also launch it by itself in additional environments. Those environments were Bedrock, Vertex AI and Foundry, sessions running through the Claude apps gateway, and sessions in which telemetry or non-essential traffic had been disabled. On each of these, Claude was able to start the review without the user typing the command.